**`SaveToRawYUVFile`**

`SaveToRawYUVFile` is the example function in the Zoom plugin's Windows raw video capture guide that writes Zoom frames to disk. It opens `output.yuv` with `std::ios::binary | std::ios::app`, so each call appends binary data. For every `YUVRawDataI420` frame from the Zoom Windows Meeting SDK it writes the Y buffer (`width * height` bytes), then the U buffer and the V buffer at `ySize / 4` bytes each.

```cpp
void SaveToRawYUVFile(YUVRawDataI420* data) {
    std::ofstream file("output.yuv", std::ios::binary | std::ios::app);

    size_t ySize = data->GetStreamWidth() * data->GetStreamHeight();
    size_t uvSize = ySize / 4;

    file.write(data->GetYBuffer(), ySize);
    file.write(data->GetUBuffer(), uvSize);
    file.write(data->GetVBuffer(), uvSize);

    file.close();
}
```